**I'm reading about Intuit's use of Claude and I've never used TurboTax. Is it Intuit's main product?**

Yes, Anthropic's case study on Intuit calls TurboTax the company's flagship product. It helps millions of Americans accurately prepare and file their taxes each year. TurboTax is also where Intuit put Claude to work: the AI financial assistant Intuit Assist for TurboTax uses Claude to explain tax calculations while customers review a summary of their federal return. During peak tax season, Claude served millions of TurboTax customers, according to Anthropic.